For a notice that stays across the top of the Claude Desktop on 3P window once a user has signed in, administrators configure the `banner` object key, listed in the app as "Organization banner" and available since version 1.7196.0. Supplying text and colors is not enough to make it appear. The app disregards all of those fields until the `enabled` boolean inside `banner` is true, so a false or missing value means no banner.